A candle maker's reorder assistant cannot know which wax supplier to check until it has read the product record. The developer wants Claude to reconsider its plan whenever new data arrives, instead of planning everything once at the start.

Interleaved thinking on the Claude API fits: Claude reasons again after each tool result comes back. Anthropic's Python inventory agent on `claude-opus-5-6` shows it with this setting:

```python
thinking={"type": "adaptive", "display": "summarized"},
```

In the tutorial's illustrative output, Claude thinks at three points. It decides that it needs stock and sales before fetching product MUG-7. It works out that 140 units at 45 a week last about 3 weeks before fetching supplier SUP-2. It compares that with the 4-week lead time before answering. The loop returns each response whole, since edited or rebuilt thinking blocks cause a 400 error, and Claude may skip thinking when a step is obvious.